The gotchas file of tax-season-organizer, a skill in Anthropic's small-business plugin, says that for S-corp shareholders self-employment (SE) tax applies only to W-2 wages and not to K-1 distributions. It marks applying SE tax to an S-corp owner's full income as a bad pattern. The skill tells Claude to ask the user to confirm their business structure before running calculations and, if unsure, to default to sole proprietor math and note that assumption.